Round-the-clock, 24/7 support for partner suppliers was the purpose of one retail AI deployment that Anthropic describes in the article announcing its Enterprise AI Transformation Guide for Retail. Guiding partners through regulatory requirements, validating documentation and handling quality assurance (QA) inquiries are the tasks this AI assistant covers. The company that deployed it is Lotte Homeshopping.